`claude://code/{session-id}` opens an existing Claude Code session in the Claude mobile app for iOS or Android. The `{session-id}` placeholder is replaced with the ID of the session to open. If the ID is unknown, the user lands on the session list in the Code tab instead. The link requires Claude Code access on the account.

```
claude://code/{session-id}
```